`/goal`, the Claude Code command that keeps Claude working until a completion condition is met, is offered under the same workspace trust rule that governs hooks defined in settings files. The reason lies in how it is built: the evaluator that checks the condition is part of the hooks system, as `/goal` wraps a session-scoped, prompt-based Stop hook.